**Q: How does competitive-brief decide who counts as a competitor, and what makes one "direct"?**

The competitive-brief skill in Anthropic's product-management plugin defines the competitive set at four levels: direct competitors, indirect competitors, adjacent competitors and substitute solutions. Direct competitors are, in the skill's words, "Products that solve the same problem for the same users in the same way." They are the products your customers actively evaluate against yours, and you will see them in your deals, in customer comparisons and in review site matchups. The other three levels cover products that solve the problem differently, products that could compete later, and entirely different ways of meeting the underlying need.